**Getting the right guidance for each part**

An operations lead plans a Claude Code plugin with several different parts: some know-how, an autonomous checker, and a link to an outside service. He asks how Claude gets the best practices for each kind.

Phase 5, Component Implementation, of `/plugin-dev:create-plugin` tells Claude to load the matching skill from the plugin-dev plugin before implementing each component type:

| Component | Skill to load |
|---|---|
| Skills | skill-development |
| Agents | agent-development |
| Hooks | hook-development |
| MCP (Model Context Protocol) | mcp-integration |
| Settings | plugin-settings |
| Legacy `commands/` format | command-development |

The last row has a condition: command-development is loaded for the legacy `commands/` format only if the user explicitly requests that format. The phase's goal is to create each component following best practices, and Claude loads each skill with the Skill tool.